**Runner says connection failure to the self-hosted Agent Proxy. What do I check?**

Three things. Confirm that the self-hosted Agent Proxy is running, that the runner resolves the proxy's host name, and that the runner reaches the proxy's port. The last two checks concern the specific runner that reported the failure, so test name resolution and port access from there. The error message helps: it contains `reach the self-hosted agent proxy at` along with the proxy's host and port, which are the values to test. A runner reports this after trying for 5 seconds before a session to connect and complete a TLS handshake, and it fails the session when it can't.